A homework-hint app on the Claude API sets effort message by message. Its developer copies those settings unchanged into the tests for two other Claude models that survived her comparison.

That copy is unsafe, because the effort levels accepted depend on the model. A measured latency search runs each combination (a set of speed changes switched on together) on each configuration carried forward, a configuration being one model, effort and thinking setting. When per-message effort is part of a combination, it is reset to each configuration's own accepted levels.

So before each run she looks up which effort levels that configuration accepts and rewrites the per-message values to use those. The results then go in the same table as the other combinations, and the stack counts only for the exact configuration measured.